**Compiler settings for a v1 TypeScript MCP server**

ES2022 serves as both `target` and `lib`, while `module` and `moduleResolution` are both `Node16`. Sources come from `rootDir` `./src` and output goes to `outDir` `./dist`; `src/**/*` is included, and `node_modules` and `dist` are excluded. Eight options are set to `true`: `strict`, `esModuleInterop`, `skipLibCheck`, `forceConsistentCasingInFileNames`, `declaration`, `declarationMap`, `sourceMap` and `allowSyntheticDefaultImports`. Together these form the tsconfig.json template in Anthropic's Node/TypeScript MCP Server Implementation Guide, part of the mcp-builder skill in anthropics/skills and intended for existing projects on v1 of the MCP TypeScript SDK.